Nadia builds software for a bike rental shop. Tourists should be able to ask Claude which models the shop lists publicly without creating an account, but seeing their own rentals should require a login, much as on the shop's website.

Lazy authentication fits this case. It lets people use an MCP server's safe tools without signing in, and Claude asks them to sign in only when they use a tool that needs it. In the Claude app, the setting is **Sign in when needed**. A safe tool reads only public data, changes nothing, and costs little to run.

The setup works only with OAuth, where each person signs in with their own account. It also takes extra code, so it is worth choosing only if some users may not have an account yet, which is true of Nadia's tourists.